**Keeping the summary plus the last three messages, safely**

A spreadsheet copilot shrinks long sessions by replacing its message list with the `compaction` block and the last three messages. The block comes from threshold compaction (beta, the `compact_20260112` edit on the Claude Messages API). The developer has just added async tools, whose calls can return several `tool_result` blocks, and the swap could now cut off a call.

Run two checks at each compaction before replacing anything:

- Was a call still running at the block, with `status: "running"` on its latest `tool_result` before it?
- Does one of the last three messages hold a `tool_result` for a call made before them?

A yes to either means the calls need the original messages. Keep the list, append the response, and continue the request. Detect compaction by the block rather than by `stop_reason`. In Python:

```python
compacted = any(b.type == "compaction" for b in response.content)
messages.append({"role": "assistant", "content": response.content})
```